**Q: Claude wants to run `rm -rf build` and I'm nervous, because I have several `build` folders. How do I know which one it means before I approve?**

Read the folder shown in the prompt. Claude Code 2.1.353 (December 18, 2026) improved the Bash permission prompt, the question that Claude Code asks before running a shell command. For a command like this one, it shows the folder that the command runs in:

```
rm -rf build
```

Combine that folder with the relative path and you know which `build` would be deleted. The improvement has two conditions: the `rm -r` has to be on its own, and its path has to be relative.